# Why your starting release sets the size of a self-hosted Claude Managed Agents upgrade

A self-hosted Claude Managed Agents deployment can move straight to 0.20.0 from any earlier release without installing the ones in between. Skipping those installations doesn't skip their changes. The preparation is grouped by starting release, and the groups accumulate: an operator on 0.17.0 works through the 0.18.0 and 0.17.0 groups, while an operator on 0.16.0 works through those two and the 0.16.0 group.

Three changes show how this plays out.

**Outcomes** belong to the 0.16.0 group. Releases after 0.16.0 dropped them, so a `user.define_outcome` event is answered with a `400` error and the task has to travel in a `user.message`. A team leaving 0.16.0 should also wait for open outcomes to complete, because one that is still open during the upgrade receives no verdict.

**Agent definitions** belong to the 0.17.0 group, so they concern teams on both releases. An agent that has a custom tool with a name starting with `ant__` can't start sessions. Sessions are also blocked when a coordinator, the agent that works with subagents, writes a skill's version differently from its subagents. The written values are compared, so `latest` doesn't match the newest version number. The fix is to pick one value and point the coordinator to the updated subagents.

**The sample server API key** is in the 0.17.0 group too. The value `<pick-a-strong-server-api-key>` is publicly known, and 0.20.0 doesn't start while it is configured. Any deployment on 0.17.0 or earlier that kept it must replace it.

A 0.16.0 deployment therefore handles all three items, and a 0.17.0 deployment handles the last two. Both still owe the 0.18.0 changes.